Information from a public Slack channel can show up in Claude's work in other channels even when a credential is locked to a single place. There are two routes. One is keyword search, which covers public channels Claude was never added to, just as it does for any workspace member. The other is workspace notes saved from a public channel, which sessions in all of the workspace's channels read. In Claude Tag, confining a credential leaves both routes open.